`status: "running"` on a `tool_result` block is how you identify an unfinished async tool call during threshold compaction (beta, `compact_20260112` edit) in the Claude API. Async tools let a single call have several `tool_result` blocks, so a call can remain in progress when the API returns the `compaction` block that holds the conversation summary. The call counts as running at that block when its latest `tool_result` before the block has this status.